An agency built a trip-planning chatbot on Claude Haiku 5.5 under its own account. A partner company wants to take over the bot, continuing travelers' saved chats from its own, unrelated account. The saved responses include the model's reasoning alongside its answers.

That reasoning arrives as `thinking` blocks, content blocks that a Claude Haiku 5.5 response can contain even when the request never mentions thinking, because adaptive thinking is on by default. These blocks are tied to where they came from: they work only in the account that produced them, or in an account linked to that one. The partner's account is neither, so the stored thinking blocks won't work there. The agency's own account can still use them, as could an account linked to it. Chats already saved should be replayed through the agency's account, which produced them.